**After `client.Files.Upload` in the Claude Go SDK I log `ExpiresAt`. I never asked for an expiry on this file, so what will be in that field?**

You'll get the zero `time.Time`. The metadata returned by a Files API upload has an `ExpiresAt` field of type `time.Time`, and a file with no expiry leaves it at Go's zero value. Treat that value as "no expiry" instead of as a date that has already passed.

A file uploaded with `ExpiresInSeconds` set has its expiry time there instead:

```go
fmt.Println(temporary.ID, temporary.ExpiresAt)
```

In this line, `temporary` is the value that `Upload` returned. Use `client.Files` with no beta header (SDK 1.65.0 or later), since requests sending `files-api-2025-04-14` get the expiry back only when one was set.